Memory for Claude Managed Agents became available in beta on April 23, 2026. Claude Managed Agents is Anthropic's fully managed harness for running Claude as an autonomous agent, with secure sandboxing, built-in tools, and server-sent event streaming. The memory beta was released under the product's standard beta header, `managed-agents-2026-04-01`, which all Managed Agents endpoints had required since April 8, 2026.